**A teammate says MCP roots were removed in 2026-07-28. Did they really drop them?**

They were deprecated, not removed. In Model Context Protocol (MCP) version 2026-07-28, the three roots types were marked deprecated under SEP-2577: `ListRootsRequest` (the server's `roots/list` request to the client), `ListRootsResult` (the client's reply) and `Root` (a directory or file the server can operate on). All three are still defined in the 2026-07-28 schema, and they remain in the specification for at least twelve months. That figure is a minimum period and not a fixed removal date. The MCP deprecated features registry is the place to check for more on the deprecation.